# Data Model: Storing Telemetry for Fallback Turns

Applications that record Claude usage usually keep one row per request. Server-side fallback, which lets another model answer a refused request, fits two tables better. The feature is a beta enabled by `server-side-fallback-2026-07-01`, on both the Claude API and Claude Models on Google Cloud (Anthropic managed). The supported models are claude-sonnet-5-5 and claude-sonnet-5-6; claude-opus-5, claude-opus-5-5 and claude-opus-5-6; claude-fable-5, claude-fable-5-1 and claude-fable-5-2; and claude-mythos-5-1 and claude-mythos-5-2.

**Table `attempt_entries`: one row per item of `usage.iterations`.**

```python
FIELDS = ("type", "model", "input_tokens", "output_tokens",
          "cache_read_input_tokens", "cache_creation_input_tokens")

def entry_rows(body: dict) -> list[dict]:
    return [
        {"position": n, **{f: entry[f] for f in FIELDS}}
        for n, entry in enumerate(body["usage"].get("iterations", []))
    ]
```

This Python code reads a parsed JSON response and keys rows by position. A unique constraint on model would fail, because an attempt that runs server tools has several entries. Declining models appear as `message`, followed by `fallback_message`. The table also preserves counts that the top level omits: in a turn passed from `claude-fable-5` to `claude-opus-4-8`, top-level `usage` showed 412 input tokens, and the declined attempt's 535 appeared only here.

**Table `turns`: one row per response.** Derive `fallback_ran` from the presence of a `fallback_message` entry. Sticky routing, which sends later requests in a conversation that set `fallbacks` straight to the earlier fallback model, yields that entry with no `fallback` block and no entry for the requested model.

For streams, name three columns `opening_service_tier`, `opening_inference_geo` and `opening_speed`. Their values, `usage.service_tier`, `usage.inference_geo` and `usage.speed`, are taken from `message_start` and belong to the attempt that opened the stream, which may not be the one that completed it.